**Q: I'm about to set up the commercial-legal plugin from Anthropic's claude-for-legal repo. When the setup interview gets to escalation, what does it want from me first?**

It wants a document before any questions. Part 3 of the plugin's cold-start-interview skill, the conversational setup that writes your team's practice profile, covers escalation and takes about 1-2 minutes. The skill tells Claude to open by asking whether you have an escalation matrix, an approval thresholds document or a delegation of authority to share. If your team or department has a shared escalation matrix or delegation-of-authority policy, that is the version Claude should ask for, pasted or linked. It serves as the baseline, and your personal overrides are asked about separately.